**Writing robust plan-capture code for the Claude Agent SDK**

A capture routine that inspects only streamed text can miss an agent's plan, since the content may instead pass through a Write tool call or land in Claude's internal plan directory. The Claude Cookbook's chief of staff agent (Python, `claude-opus-5-5`) handles this with a helper for each route: `extract_plan_from_messages`, `extract_plan_from_write_tool` and `extract_plan_from_claude_dir`. These helpers support plan mode, the planning-without-execution feature enabled by `permission_mode="plan"`.